An operations lead at a consultancy in São Paulo is comparing tools for automating customer support. His firm sells to other businesses, works in more than one language, and he wonders whether a given vendor serves only consumer brands in North America.

For Chatbase, the support platform that uses Claude, Anthropic's case study answers each point. It says Chatbase supports both B2B companies (those selling to businesses) and B2C companies (those selling to consumers), ranging from startups to enterprises like PWC. Support is provided across multiple languages and regions. The case study put 60-70% of Chatbase's customers in the US and Canada, so the base was concentrated there, but it also reported a growing presence in Brazil, the lead's own market.